No customer quote should be written while the questions it rests on remain open, and no hour should be derived from a model before the estimator has confirmed it. Both follow from one principle: work that depends on the far side of a gate waits. A paused chain also names its gate and step in its own numbering, and a question about sign-off is answered with each gate and its step, never just "there are four gates." These are the rules for chains in `approval-gates.md`, part of the Claude for Manufacturing plugin.